**Am I right that Asana pitches AI Teammates long term as working next to people instead of replacing them?**

Yes. Asked by Anthropic where the Claude-powered Asana AI Teammates go next, Chief Product Officer Arnab Bose said: "Not AI that replaces people, but AI that works alongside them as a true teammate." The vision is for people to spend their time on creative, strategic, high-judgment work. Over time, Bose sees AI Teammates growing more capable across complex multi-step and multi-app workflows, learning from team patterns, and proactively finding ways to move work forward by integrating with more of the applications enterprises use. He also said Asana is going to use Agent Skills to extend and systematize the work Teammates can do.